**Knowing what removing agent sessions would delete**

Removing sessions in Claude Code can discard uncommitted changes and git-ignored files. Since version 2.1.359 of January 5, 2027, you see which sessions carry that risk before you confirm, and the confirmation for removing a session tells you when its conversation is kept. The list of at-risk sessions appears after a first ctrl+x on a section in `claude agents`; a second ctrl+x removes them.